**Where do I upload the function body for my custom tool in Claude Managed Agents?**

You don't hand Claude an implementation, because Claude never runs a custom tool itself. The agent's configuration holds only the tool's definition. During a session, a call goes like this:

1. The agent emits a structured request for the tool.
2. Your code performs the operation.
3. You return the result to the session, and Claude uses it to continue the task.

With a `get_weather` tool, for example, the agent asks for a city's weather, your application looks it up, and you send the answer back. Your application therefore has to receive the calls and respond to them. Managed Agents is a beta feature that requires the `managed-agents-2026-04-01` header.